The first scheduled run finished overnight and the summary file exists, yet nothing arrived in the legal team's chat. The legal operations analyst who set it up is trying to work out why.

With Reg Monitor, from Anthropic's claude-for-legal repository, the first thing to check is whether the delivery channel was set. By design the agent does not send Slack messages itself. The `digest-writer` worker emits a `handoff_request`, and the orchestrator routes it to a Slack send worker. The orchestrator reads the channel from the **House style → Reg digest** field of the regulatory-legal configuration. That field must be set before the first scheduled run, or the handoff will dead-letter.

If the team would rather get the digest by email or in a Confluence page, the analyst swaps the handoff target in the orchestrator allowlist.